**Am I right that a Claude Tag Slack channel's instructions can be pieced together from several levels, with the broadest coming first?**

Yes, and the Anthropic Terraform provider shows the pieces. On the `anthropic_beta_claude_tag_slack_channel` resource, the read-only `sources` attribute reports which settings level each setting comes from. Its entry `sources.instructions` is a list of every settings level that contributes text to `instructions`. The list runs broadest first, which is the order in which the text of those levels is joined. When no level contributes any text, the list is empty.

The other entries under `sources` (`enabled`, `environment_id`, `guest_policy`, `model` and `reply_mode`) each report the settings level of one value and are not lists.